**Q: A Safety Case came in with Customer A's user profile on it. I figure it's all their data, so I was going to forward the whole thing. Any problem?**

Yes, filter it first. An Enterprise Frontier Safeguards (EFS) Safety Case may name a single customer's user profile and still list messages belonging to other customers of your platform.

Before Customer A sees it, remove everything except the messages you sent with Customer A's user profile. To work out who a message belongs to, take its message ID and look it up in the log of message IDs that your platform keeps. Go through the listed messages one by one, since the profile named on the case doesn't establish who owns each of them.